**Q: If Claude builds a spreadsheet and a slide deck in separate calls, how do I keep the numbers matching?**

Prepare the figures in Python and insert them, already formatted, into both prompts. The Claude Cookbook's financial Skills notebook computes or reads totals, returns, Sharpe ratio, beta and top holdings before it calls the Excel (`xlsx`) or PowerPoint (`pptx`) skill:

```python
top_holdings = portfolio_df.nlargest(5, "market_value")
prompt = f"""
- Total portfolio value: ${portfolio_data["total_value"]:,.2f}
- Sharpe Ratio: {portfolio_data["performance_metrics"]["sharpe_ratio"]:.2f}
"""
```

`portfolio_df` is the pandas DataFrame of holdings, and `portfolio_data` holds the loaded portfolio figures. `nlargest(5, "market_value")` finds the top 5 holdings, `:,.2f` adds thousands separators and two decimals, and `:.2f` gives two decimals. The workbook prompt and the deck prompt read these same objects, so both generated files draw on the same data.